A request to `claude-opus-4-6` can include `speed: "fast"`, succeed without any error, and still arrive at ordinary speed with ordinary billing. Reading `usage.speed` in the Claude API response shows the speed that was actually applied. This happens because Claude Opus 4.6 lost fast mode on June 29, 2026. Switching the model to Claude Opus 4.8 is the way to keep using fast mode.